**Do async tool results change when a conversation is resent for you?**

If your code passed Claude an async tool's running result or late result, and the conversation later gets resent in full to start a new message thread, that result goes out again in the form you originally supplied. This holds when the resend, known as a replay, is performed by the SDK's thread helper. Message threads are a beta of the Claude Messages API and need the header `message-threads-2026-08-12` on every request.